**`MCP_CLIENT_SECRET` in Claude Code**

`MCP_CLIENT_SECRET` is a Claude Code environment variable that holds an OAuth client secret. It is meant for MCP (Model Context Protocol) servers that require pre-configured credentials. Adding such a server with the `--client-secret` flag otherwise brings up an interactive prompt, and having the secret in this variable avoids that prompt.